**Q: My tool returns JSON rows. When Claude calls it from Python through programmatic tool calling, does its code get a ready-made list?**

No, it gets a string. In programmatic tool calling on the Claude API (code execution tool version `code_execution_20260120` or later), each of your tools becomes an async Python function that accepts a single dict of arguments. The return value is the text of the `tool_result` that your application sends back. When Claude's code needs structured data, it parses that text itself. For a tool named `query_database`:

```python
rows = json.loads(await query_database({"sql": "<sql>"}))
```

Here `{"sql": "<sql>"}` is the one argument dict, `await` yields your result text, and `json.loads` turns it into rows the script can filter.